**Briefing: mistakes the skill-creator skill warns about in benchmarks**

The skill-creator skill in Anthropic's claude-plugins-official GitHub repository compares runs made with a skill against baseline runs and shows the result in an eval viewer. The viewer's "Benchmark" tab displays pass rates, timing and token usage for each configuration, along with per-eval breakdowns and analyst observations. Several instructions guard what reaches the viewer.

**Wrong field names.** The viewer depends on the expectations array in `grading.json` using `text`, `passed` and `evidence`. Alternatives like `name`/`met`/`details` must not be used.

**A hand-made benchmark in the wrong shape.** Anyone generating `benchmark.json` manually should follow `references/schemas.md`, which holds the exact schema the viewer expects. Order matters too: each with_skill version goes before its baseline counterpart.

**Unclear or misplaced assertions.** An assertion is a check graded against a run's outputs. Good ones are objectively verifiable and carry descriptive names, so a glance at the benchmark viewer shows what each one checks. Skills that are subjective, with writing style and design quality as the examples, are better judged qualitatively, and things needing human judgment should not have assertions forced onto them.

**Trusting the aggregates alone.** Summary statistics can hide patterns, so Claude does an analyst pass over the benchmark data, guided by the "Analyzing Benchmark Results" section of `agents/analyzer.md`. It looks for assertions that always pass regardless of the skill (non-discriminating), evals with high variance (possibly flaky), and tradeoffs in time and tokens.